**Why a Team or Enterprise user gets a local review**

If a member of a Team or Enterprise plan types `/code-review ultra` and sees a local review run in the session, the Claude Code version may be the cause: releases before v2.1.321 behave that way on these plans. Updating to v2.1.321 or later satisfies one condition. The user also needs access to cloud sessions, and the organization needs usage credits turned on. These are the plan-specific requirements for ultrareview, the multi-agent cloud review that Claude Code offers as a research preview.